A photo lab's order bot downloads customer images from a web portal and then opens them in a desktop retouching program. The developer assumes Claude can control only one surface per request and has been alternating between two setups.

A single Messages API request can declare both client toolsets, computer use and browser use:

```json
{
  "tools": [
    { "type": "computer_toolset_20260801" },
    { "type": "browser_toolset_20260801" }
  ]
}
```

When merging the setups, she has to watch for two collisions, each rejected with an `invalid_request_error`. The same toolset can't appear twice. Another tool also can't carry a declared toolset's name, so a tool named `computer` can't sit beside `computer_toolset_20260801`, and one named `browser` can't sit beside `browser_toolset_20260801`. Her old custom `browser` function needs a new name or removal.